A publisher exposes its manuscript catalog to Claude and needs to fix a wrong address in the connection. Its platform team deploys with Kustomize and named the install `catalog-tunnel`, while the repair commands they were handed all look written for someone else's cluster.

The Claude Enterprise procedure for correcting an MCP tunnel domain or ID has conventions that cover this case, unless a step says otherwise. Helm commands use `values.yaml` and the name `mcp-tunnel`. An install with another name substitutes that name in each step and command, including those on linked pages. Argo CD and `kubectl apply` installs, Kustomize included, follow the Helm instructions wherever their tool has none of its own. Docker Compose commands run in the install's deployment directory.

So where the team meets a Helm step written as `kubectl -n mcp-tunnel`, it writes `kubectl -n catalog-tunnel`.